**Annotated listing: calling `claude-opus-5-6` from an AKS pod in Python**

This program runs in an Azure Kubernetes Service (AKS) pod configured for Entra Workload Identity and authenticates to the Claude API with the Anthropic Python SDK.

```python
import os
from pathlib import Path

import anthropic
import requests
from anthropic import WorkloadIdentityCredentials


def fetch_entra_token_via_federation() -> str:
    federated_token = Path(os.environ["AZURE_FEDERATED_TOKEN_FILE"]).read_text()
    response = requests.post(
        f"https://login.microsoftonline.com/{os.environ['AZURE_TENANT_ID']}/oauth2/v2.0/token",
        data={
            "client_id": os.environ["AZURE_CLIENT_ID"],
            "grant_type": "client_credentials",
            "scope": "api://<APP_ID>/.default",
            "client_assertion_type": "urn:ietf:params:oauth:client-assertion-type:jwt-bearer",
            "client_assertion": federated_token,
        },
        timeout=5,
    )
    response.raise_for_status()
    return response.json()["access_token"]


client = anthropic.Anthropic(
    credentials=WorkloadIdentityCredentials(
        identity_token_provider=fetch_entra_token_via_federation,
        federation_rule_id=os.environ["ANTHROPIC_FEDERATION_RULE_ID"],
        organization_id=os.environ["ANTHROPIC_ORGANIZATION_ID"],
        service_account_id=os.environ["ANTHROPIC_SERVICE_ACCOUNT_ID"],
        workspace_id=os.environ.get("ANTHROPIC_WORKSPACE_ID"),
    ),
)

message = client.messages.create(
    model="claude-opus-5-6",
    max_tokens=1024,
    messages=[{"role": "user", "content": "Summarize what a pod is."}],
)
print(next(block.text for block in message.content if block.type == "text"))
```

**The function is hop one.** It reads the token that Kubernetes projected into the pod and submits it to Microsoft Entra ID as the `client_assertion` of a `client_credentials` grant. The fields travel as form data, and `client_assertion_type` declares the assertion to be a JWT bearer. The return value is the Entra access token as a string. Replace `<APP_ID>` with the client ID of the app registration that represents the Claude API audience; `client_id` carries the managed identity's client ID instead.

**The credentials object is hop two.** No line posts to Anthropic's `POST /v1/oauth/token`, because the SDK exchanges the Entra token there. `WorkloadIdentityCredentials`, imported from `anthropic`, receives the function itself rather than its result. It also receives the IDs of the federation rule, organization, service account, and workspace. The workspace ID is read with `os.environ.get`, and the other three with direct indexing.

**The message call is ordinary.** Once the client is built with `credentials=`, `client.messages.create` is written as in any other Claude API program.